**A teammate wrote `--allowed-tools` in our Claude Code GitHub Action workflow, and I've only ever seen `--allowedTools`. Is his version a typo I need to fix? And what format does it expect?**

His spelling is valid. `--allowed-tools` is an alias for `--allowedTools`, and both work, so you can leave it alone or pick one form for consistency.

Either spelling belongs in `claude_args`, the input of the `anthropics/claude-code-action` step that passes CLI arguments to Claude Code. The value is a list of tools to pre-approve, with the names separated by commas. There is also a settings-based route for built-in tools: add a `permissions.allow` rule to the action's `settings` input.